**Q: I heard Claude is just one small add-on inside Athena Intelligence's product. Is that right?**

No. According to Anthropic's case study on Athena Intelligence, Claude powers the vast majority of the autonomous work done on the Athena platform. The case study also describes Claude as the core intelligence layer across every major Athena workflow, so its role is central to the product. Athena is a startup that pairs an AI-native workspace with an autonomous agent for repetitive knowledge work, and it selected Claude for that core layer based on capabilities the case study says proved decisive in production.